Counting the tokens that Claude generated works differently for streamed and unstreamed calls to the Messages API. During a stream of Server-Sent Events, the figure comes with the event shown first below, `message_delta`. When the reply is one JSON body, the output figure sits next to the input figure in the `usage` object, as `output_tokens` and `input_tokens`, and a `jq` path reads either one from the saved `$response`.

```
event: message_delta
data: {"type":"message_delta","delta":{"stop_reason":"end_turn"},"usage":{"output_tokens":12}}
```

```bash
input_tokens=$(echo "$response" | jq -r '.usage.input_tokens')
```